It is late, and Theo only skimmed the Property case assigned for tomorrow. In a practice session he misses the holding, then cannot name the facts the court relied on, then cannot say what the lower court did. He starts guessing.

The `cold-call-prep` skill in the Law Student plugin of Anthropic's claude-for-legal repository has an instruction for this point. Its drill first has Claude ask narrower questions when a student is wrong or stuck. If the student is genuinely lost, Claude is told to send them back to re-read the case, saying: "This is a re-read, not a guess-your-way-through. Come back when you've read it again." The skill describes itself as a test that the student did the reading, and it says its questions require text the student has absorbed.